Two plugins at a veterinary clinic group need corrected files. The company owns the appointment-notes plugin, and one vet built the feeding-plan plugin for herself. The developer wants to publish both fixes from her terminal.

Only one of them can go through the Plugins API on Claude Platform, because where a new version is stored depends on the plugin's owner and its marketplace. The appointment-notes plugin is organization-owned and sits in a `manual` marketplace, so she uploads a version through the API. If that plugin is not pinned (fixed to a chosen version by setting `served_version_id`), members can lose it after the upload through content scanning.

The feeding-plan plugin is member-owned, also in a `manual` marketplace. The Plugins API cannot upload to it. Its owner, the vet, has to store the new version herself in claude.ai.